**Q: Any way to keep requests going on Claude Fable 5.2 instead of getting the 400 when my history edits invalidate thinking blocks?**

Yes, through a beta option on Claude Fable 5.2 and Claude Mythos 5.2. The 400 comes from the prefix check, which fails when `system`, `tools`, or an earlier message changed before a thinking block. Send the `thinking-binding-controls-2026-08-01` beta header and set `thinking.block_binding.prefix_mismatch_behavior` to `"drop_block"`. This fragment shows only that setting:

```json
{
  "thinking": {
    "block_binding": {
      "prefix_mismatch_behavior": "drop_block"
    }
  }
}
```

The API then discards the affected thinking blocks and continues without the error. Each dropped block appears in a top-level `input_transformations` array in the response. Use this as a stopgap while you fix the edit.